**Q: I'm new to the S&P Global plugin. If I understand correctly, the funding-digest skill gives me a short written recap along with the PowerPoint file, not just the file. Is that so?**

That's right. In its final step, the funding-digest skill in the anthropics/financial-services repository tells Claude to copy the finished `.pptx` to `/mnt/user-data/outputs/` and share it with the `present_files` tool. Claude then gives a summary of 2–3 sentences. It states the number of rounds and the total raised, following the pattern "Your digest covers X rounds totaling $Y raised across [sectors]." The recap also calls out the single most notable deal with its valuation and flags concerning trends such as down rounds or valuation compression.